**`wrkspc_` IDs cover the default workspace too**

`wrkspc_` begins the ID of every workspace in a Claude Console organization, and the default workspace is no exception. In the beta Usage and Cost Analytics API, its rows show that ID in `workspace_id`, just as rows for other workspaces show theirs. The same ID can be sent in the `workspace_ids[]` filter. When a report contains an ID that nobody recognizes, Get Workspace settles the question: for the default workspace it returns `"name": "Default"`.